A 400 error from the Claude API right after changing `tools` or the system prompt in a running conversation can appear even when the change was timed to follow a compaction. The way around it is to carry new instructions or tool changes in `messages`, on platforms that support this; the in-message form for adding, removing, or turning off tools is a beta feature. The mechanism behind the rejection is the prefix check, and it concerns only the Claude models that run it.